**Eval harnesses and the Claude Agent SDK**

An eval harness is a setup that runs test cases against an agent and scores the results. According to Anthropic's Agent SDK workshop, which covers the SDK's Python API, the Claude Agent SDK doesn't have a built-in one yet. For production agents, most teams build a simple harness themselves. It holds a list of (prompt, expected_behavior) pairs, runs them, and has a model judge the outputs.